A computer science student building an iPhone video chat for a class project knows the individual calls he has to make but not the order they belong in.

The iOS Session Join Pattern, an example for the Zoom Video SDK in the Zoom plugin for Claude (repository anthropics/knowledge-work-plugins), puts the sequence into a single Swift function:

```swift
func joinSession(sessionName: String, userName: String) async throws {
  let token = try await tokenClient.fetchVideoToken(sessionName: sessionName, userName: userName)

  try videoSDK.initialize(with: initParams)
  videoSDK.delegate = self

  try videoSDK.joinSession(
    sessionName: sessionName,
    userName: userName,
    token: token
  )

  try videoSDK.audioHelper.startAudio()
  try videoSDK.videoHelper.startVideo()
}
```

Read from top to bottom, the function fetches a token, initializes the SDK, sets the delegate, joins the session, and then starts audio and video. It takes the session name and the user name as strings and is declared `async throws`. The example's notes add that media start should be triggered after the successful join callback when possible.